Hobby pilots submit drone flight plans to a checker built on the Claude API, and its developer wants the largest time saving available: have the model skip its reasoning step altogether.

That means turning thinking off, which some Claude models accept at some effort levels and others reject. Removing the thinking tokens usually shortens the task. It is also the steepest capability trade among the latency levers, and it can cost a large share of quality.

A second effect can eat into the gain: some models move their reasoning into the visible reply once thinking is off, so replies may grow. The developer therefore runs the eval with thinking on and off and compares three things: quality, seconds per task and output tokens.